After an outage, an engineering team may write a post-mortem, a report that reviews the incident and traces its underlying cause. One example prompt in the Claude plugin marketplace asks for exactly that: "Write a post-mortem for yesterday's database outage with root cause analysis". The prompt is labeled Incident Response and comes from the listing for the Engineering plugin.